The CI pipeline for a podcast transcription service exports `ANTHROPIC_ORGANIZATION_ID` and `ANTHROPIC_WORKSPACE_ID`. An engineer wants to drop both IDs from the Terraform code, assuming that the environment will fill them in.

It won't. The Anthropic Terraform provider takes its `organization_id` and `workspace_id` arguments from the provider block and nowhere else. The two variables are federation environment variables, and they are part of the credential. Settings with the same names in a profile file also belong to the credential: a profile's `workspace_id`, for instance, says which workspace to sign in to.

On the Claude API, `organization_id` is required and `workspace_id` is optional, so the engineer keeps the values in the block:

```hcl
provider "anthropic" {
  organization_id = "00000000-0000-0000-0000-000000000000"
  workspace_id    = "wrkspc_00000000000000000000000"
}
```

The provider then checks the credential against these arguments.